**Where a failed Zoom tool call can go wrong**

A failing call to a Zoom MCP tool has two possible origins: the error may come from the MCP protocol layer, or it may come from the Zoom API-style behavior that sits underneath the tool. This split is the starting claim of `error-codes.md`, a reference file in the `zoom-mcp` skill of the Zoom plugin, which is a partner-built Claude plugin kept in anthropics/knowledge-work-plugins for planning, building and debugging Zoom integrations.